A solo practitioner comes back from two weeks away and cannot remember which engagements are open or which one her assistant tool is currently working in. In the AI Governance plugin (ai-governance-legal) of Anthropic's claude-for-legal repository, each engagement is a "matter" with its own folder, named by a short identifier called a slug. The matter-workspace skill gives her an overview:

```
/ai-governance-legal:matter-workspace list
```

The skill tells Claude to enumerate `matters/*/matter.md`, read each file's front-matter or first few lines to extract status, and print a table with six columns: Slug, Client, Matter type, Status, Opened and Active. The currently active matter is marked with `*`. If any closed matters exist in `_archived/*`, they appear under a separate "Archived" heading, apart from the open ones.